The owner of a small sailing charter site wants its booking assistant to answer "Is it windy on the bay this afternoon?" with information from today's web, showing the reply while it is being written. She had planned to scrape a forecast page herself and paste the text into each prompt.

Claude's web search tool can be attached to a streaming Messages API request instead. She adds one entry to `tools`, giving the type `web_search_20250305`, the name `web_search` and `max_uses` of 5, and streams as usual. In the Python SDK with Claude Opus 5.6:

```python
client = anthropic.Anthropic()

with client.messages.stream(
    model="claude-opus-5-6",
    max_tokens=1024,
    tools=[{"type": "web_search_20250305", "name": "web_search", "max_uses": 5}],
    messages=[{"role": "user", "content": "Is it windy on San Francisco Bay today?"}],
) as stream:
    for text in stream.text_stream:
        print(text, end="", flush=True)
```

The search call, its results and the written answer all come back in that one stream.